On her first week as office manager at a dental practice, Priya is handed a very large spreadsheet that her predecessor and the team built over time. It has many tabs and formulas, and she has no idea where to begin reading.

When a large spreadsheet like this lives in Claude Sheets, a walkthrough helps. Claude Sheets is the working spreadsheet that a user, their team and Claude can edit together, created by asking Claude for a tracker, budget or model in a chat. Walkthroughs are among the features Anthropic listed as newly usable when Claude Sheets became generally available.

A walkthrough is a step-by-step tour of a large sheet, given by Claude. Priya can take that tour one step at a time to find her way around the sheet she inherited.